**The `admin` block of `gateway.yaml`**

The `admin` block turns on two features of the Claude apps gateway: the `/v1/organizations/spend_limits` endpoint, which mirrors the Anthropic Admin API, and per-developer spend enforcement on `/v1/messages`. Omitting the block disables both. It takes `write_keys` and `read_keys` as `{ id, key }` entries, along with `admin_groups` and `blocked_message`. The caps themselves aren't written here; they are set through the admin API.

```yaml
admin:
  write_keys:
    - { id: terraform, key: "${GATEWAY_ADMIN_WRITE_KEY_TF}" }
  read_keys:
    - { id: reporting, key: "${GATEWAY_ADMIN_READ_KEY}" }
  admin_groups: [platform-finops]
  blocked_message: request an increase at https://go.example.com/claude-limits
```